Two outcomes are possible when a provider or model gateway refuses the `thinking.block_binding` field or the `thinking-binding-controls-2026-08-01` beta from a self-hosted Claude Managed Agents server. For some refusals, the server tries the call again without either one, so the turn doesn't fail. For others, the turn fails. In that second case, stop sending the field and the beta by turning off `inference.thinking_binding` (`CMA_INFERENCE__THINKING_BINDING`). Be aware that models that omit thinking text by default will then silently lose their earlier reasoning.